A workspace that retains data is what Claude Platform requires before you set up customer-managed encryption keys (CMEK) with Azure Key Vault. A new workspace is the ideal choice, because existing data stays under Anthropic's key. Claude Enterprise has a different item to cover in advance: some of its features turn off or change under CMEK, so you should know which ones are affected before you begin.